An online store labels each support ticket with a one-word category. Its developer capped the response at a very small number of tokens and told Claude Fable 5.1 in the prompt not to deliberate. On Claude Fable 5.2, some responses contain no label at all.

The cause is how the Messages API counts `max_tokens`: thinking tokens count toward it. With a small limit, a Claude Fable 5.2 request can end with `stop_reason: "max_tokens"` after a `thinking` block and before any text. The prompt line that usually kept Claude Fable 5.1 from thinking doesn't keep Claude Fable 5.2 from thinking at `medium` effort and above, so the allowance can run out before the label.

Two fixes work. Raise `max_tokens` so that there is room for thinking as well as the answer, or choose a lower effort level, the setting that controls how deeply the model thinks.